**Which betas each client handles when working with files on a self-hosted server**

Session commands in the `ant` CLI need two flags when files are involved on a self-hosted Claude Managed Agents server, where the Files API is in preview:

```text
--beta managed-agents-2026-04-01 --beta self-hosted-files-2026-12-09
```

SDK session calls differ, because they supply the Managed Agents beta automatically. The files beta is still yours to pass there, call by call, and it shouldn't be configured once on the client. With cURL, it goes in a header:

```text
anthropic-beta: self-hosted-files-2026-12-09
```